**Errata for our internal Claude cheat sheet**

Five entries on the team cheat sheet were wrong. Please update any printed copies.

**Entry 2, Amazon Bedrock.** It read `claude-opus-4-6`. Bedrock uses its own style of model ID, so Claude Opus 4.6 there is `global.anthropic.claude-opus-4-6-v1`, called on the `bedrock-runtime` endpoint with either InvokeModel or Converse.

**Entry 5, knowledge dates.** It gave August 2025 as the date through which Claude Opus 4.6 is most reliable. August 2025 is the training data cutoff. The reliable knowledge cutoff is May 2025. The rest of the entry stands: 1M-token context window, text and images in, text out.

**Entry 7, prompt caching.** It stated one cache read rate for all models. A read costs 10% of base input price on Claude Opus 4.6, but 5% on Claude Opus 5.5, Opus 5.6, Sonnet 5.5, and Sonnet 5.6, and 2.5% on Claude Fable 5.1, Fable 5.2, Mythos 5.1, and Mythos 5.2.

**Entry 9, thinking.** It marked every current model "always on." Adaptive thinking, in which the model decides how much to think, has that mark on Claude Sonnet 5.6, Claude Opus 5.6, and Claude Fable 5.2. Claude Haiku 5.5 is plain adaptive. Claude Opus 4.6 is adaptive, with extended thinking (the manual `budget_tokens` mode) deprecated.

**Entry 12, long outputs.** It said that all Opus models can produce 300k output tokens. That limit is a beta on the Message Batches API, enabled by the header `output-300k-2026-03-24`, and it covers these nine models:

- Opus: 4.6, 4.7, 4.8, 5, 5.5
- Sonnet: 4.6, 5, 5.5
- Haiku: 5.5

Claude Opus 5.6, Claude Sonnet 5.6, and Claude Fable 5.2 are not among the nine named models.